The `tres-export-3rd-party-contacts` skill in the TRES Finance plugin for Claude Code calls the TRES GraphQL query `accountTxsSummary` with these starting variables:

```json
{
  "limit": 500,
  "offset": 0,
  "identificationState": "UNIDENTIFIED",
  "excludeInternalAccounts": true,
  "fiatCurrency": "usd"
}
```

The skill then tells Claude to paginate through every result. It raises `offset` by 500 on each call and continues until all the entries reported in `totalCount` have been collected.